Default design system is a setting in Share that an organization owner turns on to make one Claude design system the organization's default. The same result comes from choosing Set as default next to it in Settings > Design systems. Each organization has one default, so setting a new one replaces the old. The design system has to be shared with everyone beforehand; otherwise Claude shows "This design system can't be the default yet". Design systems are in beta on Pro, Max, Ultra, Team and Enterprise plans.